**I'm drafting a charter for an MCP Interest Group. Should I paste in the meeting, voting and escalation rules, and do I have to fill out every section?**

No on both counts. Under SEP-2149 (Final, created 2025-01-15), a Model Context Protocol group charter holds information specific to that group. The governance rules in Part 1 of SEP-2149, which cover matters such as meetings, decision-making and escalation, apply automatically and don't need repeating.

Template sections marked "(WG only)" are required for Working Groups but optional for Interest Groups. Authority & Decision Rights is one such section: a Working Group must define its decision authority there, while your Interest Group, which makes no binding decisions, can leave it out.